Microsoft Foundry matches the Claude API in the beta headers that it lists for fallback credit. A request can carry any one of these:

- `fallback-credit-2026-07-01`
- `server-side-fallback-2026-07-01`
- `fallback-credit-2026-06-01`
- `server-side-fallback-2026-06-01`

Fallback credit is in beta and works on the Messages API only. It lets a retry on another model send the token from a refusal and pay the cache read price for the part that the first model read from its cache.